**Planning a rollout timeline. Which data-handling options need lead time with Anthropic?**

Two options on Claude Models on Google Cloud (Anthropic managed) start with a request. Zero data retention (ZDR) is available on request. Customer-managed encryption keys (CMEK), which let you use your own Google Cloud KMS key, must be turned on for the organization by your Anthropic account representative.

Once CMEK is on, the remaining work is yours. Open the Claude Console, then create, add, verify, and attach the Google Cloud KMS key. Anthropic's instructions for setting up CMEK with Google Cloud KMS have a **Claude Platform** tab, and that tab holds the steps you perform in the Claude Console. The organization in question is the one that your Google Cloud setup created.